Students using Lucía's tutoring chat often press Stop halfway through an explanation. The half-finished reply gets saved to their history looking just like a full answer, and she has been guessing at cut-offs by checking whether the text ends in a period.

Her Stop button calls `interrupt()` in the Claude Agent SDK for TypeScript, and a reliable marker exists for this case. In version 0.3.214, assistant messages truncated by `interrupt()` began carrying `aborted: true`, so consumers can distinguish a mid-stream partial from a completed message. Lucía can replace her punctuation check with a test of that field:

```ts
if (message.aborted === true) {
  // save as a partial reply
}
```

This requires version 0.3.214 or later, since the marker was introduced in that release.